# Worked example: one participant, two Anthropic Interviewer studies

Mara uses Claude Pro. She completes a session with Anthropic Interviewer, Anthropic's research survey tool, in April 2026 and a session for a second study later that year. Both fall under the terms for sessions completed on or after March 23, 2026. The steps below trace what Anthropic collects and what it may do afterward.

**Collection.** For each session, Anthropic gathers Mara's interview answers, any survey or study metadata tied to them, her associated account data, and participation metadata such as timestamps and session identifiers. Together these make up her Study Participation Data.

**Relating answers to usage.** Anthropic wants to understand how the perspectives that people share relate to the ways people use Claude. To that end, it may combine Mara's interview responses with summaries of her Claude usage data. Those summaries are aggregated and privacy-preserving, and the analysis relies on automated techniques that group related responses together.

**Looking across studies.** Because Mara took part in more than one study, her two sets of responses may be analyzed together. The aim of that analysis is to understand how perspectives change over time.

**Hearing back.** Mara may later receive an email from Anthropic that shares published findings or insights from the research interviews she joined.

Collection happens whenever she participates. The usage analysis, the cross-study analysis and the email are things that Anthropic may do, and none of them is promised for every participant.